Why should educator voice sit at the center of decisions about AI? Understanding the answer is one of three outcomes a Claude Academy course aims for. A second is knowing the contents of a workshop kit and how to run one's own session with it. The third is seeing that kit's link to AI Fluency for pK-12 Educators. These are the goals of AI Fluency for pK-12 Train the Trainer.